The front-desk lead at an architecture firm wants a lobby tablet that shows who is expected today, invites guests, fixes or cancels invitations, and marks people as arrived. The developer building it turns to Zoom Rooms Visitor Management. In the granular-scopes reference of the Zoom plugin, from Anthropic's knowledge-work-plugins repository, these endpoints use OAuth scopes prefixed `visitor_management:`, each listed in a plain form and an `:admin` form:

```
visitor_management:read:list_invitations     list visitors by location
visitor_management:read:invitation_details   details by invitationID
visitor_management:write:invitation          send an invitation
visitor_management:update:invitation         update an invitation
visitor_management:delete:invitation         delete an invitation
visitor_management:write:check_in            check in a visitor
```

The admin form adds the suffix, as in `visitor_management:write:check_in:admin`. The visitor list itself falls under an invitation scope, `read:list_invitations`.